The MCP config is where a channel server is registered so that Claude Code knows how to start it. A project-level `.mcp.json` in the same directory as the server uses a relative path:

```json
{
  "mcpServers": {
    "webhook": { "command": "bun", "args": ["./webhook.ts"] }
  }
}
```

User-level config in `~/.claude.json` takes the full absolute path instead, so the server can be found from any project. Channels are in research preview, and Team and Enterprise organizations must explicitly enable them.